To keep token use down, a mobile game studio chops its crash-report tool's output to the first fifty entries before handing it to Claude, and useful reports get lost in the cut. Programmatic tool calling on the Claude API removes the need for that trimming.

With this feature, Claude writes code that calls the tool inside a code execution container. Intermediate tool results go to that running code and are not loaded into the context window, the text the model reasons over. The code can filter the full crash list by device or aggregate it into counts. Once all code execution completes, Claude receives only the final output.

The studio enables it on a supported model such as `claude-opus-5-6` by adding the code execution tool (`code_execution_20260120` or later) and setting `"allowed_callers": ["code_execution_20260120"]` on the crash-report tool.